# Design note: rolling out Claude Tag for an engineering group

This note records how our group will arrange Claude Tag, which is Claude in Slack.

**Default surface.** Shared work goes in team channels, where people can see and steer it. One-to-one DMs are for personal tasks on someone's own connections and for data that shouldn't run through a shared channel connection. Where either would do, we choose a channel, since Claude can reuse the work in later threads and teammates can find, redirect or extend it.

**Standing work.** Routines are tied to a channel. The weekly release digest will be set up in the channel where it should appear, and it will run with that channel's connections.

**Rules for many channels.** These live in Claude Tag admin settings. Workspace instructions cover every channel in a workspace, and our Claude Tag admin or an organization Owner can write them. Slack instructions cover all of Slack and come from an organization Owner.

**Posting across boundaries.** Claude can post into other public channels, under rules that vary with where the request is made. It can't post into a channel in a different workspace, so no plan depends on that. Our Slack Connect channel, shared with a vendor company, gets no answers from Claude unless an Owner or a Claude Tag admin turns it on there, and access would then be limited.

**Enforcement.** We treat `CLAUDE.md`, the conventions file at a repository's root, as guidance, and a required status check as a gate. Requirements that a pull request carry a label, pass a check, or be approved by someone besides the person who asked Claude for the change become repository rules, not memory notes or skills.